**Where the workspace ID goes when creating a memory on Google Cloud**

*I have memory creation working on Claude Platform on AWS, where I pass my workspace in a header. I'm porting the call to Google Cloud now. Same header?*

Anthropic's example for Google Cloud (Anthropic managed) does it differently: it sends no `anthropic-workspace-id` header at all. Both the Google Cloud project and the workspace ID go into the URL path of the beta Create a Memory request:

```
/v1/projects/$ANTHROPIC_GOOGLE_CLOUD_PROJECT/locations/global/workspaces/$ANTHROPIC_GOOGLE_CLOUD_WORKSPACE_ID/invoke/v1/memory_stores/$MEMORY_STORE_ID/memories
```

Compare the Claude Platform on AWS example, which identifies the workspace with a header:

```bash
-H "anthropic-workspace-id: $ANTHROPIC_AWS_WORKSPACE_ID"
```

To match the Google Cloud example, leave that header line out and place the workspace ID after `/workspaces/` in the URL on `claude.googleapis.com`.